**Cancelling a job that an async tool call started**

Cancelling takes two separate actions on Claude Platform. The application's own code has to halt the job, since nothing sent to Claude does that. Claude also has to learn that the call is over, through a `tool_result` that opens with the job ID or another identifier, continues with unsent output, and closes with the two recommended sentences:

```json
{
  "type": "tool_result",
  "tool_use_id": "toolu_01",
  "content": "Job 7: 4 of 6 servers updated. This tool call was stopped before it finished. Its outcome is unknown.",
  "status": "failed"
}
```

That block is the call's `failed` result.